Giving someone the `managed` role in Claude Enterprise, either by changing an existing member's role or by inviting a new person, requires more than the scope for member changes. The Enterprise Admin API key must hold the group write scope too, so select `write:members` plus `write:rbac_groups`. An invite that places the person in groups depends on that identical combination of scopes.